**Briefing: Scaling Anthropic's Field Marketing Digest Beyond Account Executives**

**Subject.** Adam Ward, an Anthropic field marketer, uses Claude Code to convert one weekly sales report into a tailored Monday briefing for each account executive he supports. He documented the system in an article dated August 24, 2026, and the points below are his claims as of that date.

**New audiences.** Anthropic's business development representatives (BDRs) wanted a version of their own. Ward's team duplicated the prompt and changed one field, since the CRM links BDRs to accounts through a relationship different from the one used for account reps. Nothing in the prompt's structure or content rules had to change, and the BDRs were live within two days. Ward has since repeated the exercise for the customer success and alliance teams, and he also provides an overview of all marketing activities to cross-functional partners outside sales.

**Broader content.** Collaboration with other marketing teams enriched the underlying data over time. The briefing now covers blog articles, ebooks, customer stories, webinars, and events run within the partner ecosystem.

**Oversight.** The full text of each Monday's send goes into an archive, which lets Ward retrieve what a given seller got on a given date. Managers receive one roll-up showing recommendations for their entire team. Ward continues to read the output, although his approval is no longer required before it goes out; during a holiday of his a few weeks before the article, the Monday send ran by itself with no problems.

**Evidence of effect.** Ward reported that registrations for an executive dinner had recently doubled within a week. His explanation was that the right reps had the right event in front of them on Monday morning.